**Inner TLS: the certificate the MCP tunnel proxy presents**

During inner TLS, the proxy of an MCP tunnel (Claude Platform, research preview) presents its server certificate. A CA (certificate authority) registered on the tunnel must have signed that certificate directly, with no intermediates in between. The `ExtendedKeyUsage` extension may be absent, but when present it has to include `serverAuth`. Both rules matter to teams issuing from their own PKI, as the setup component generates compliant certificates on its own.